A customer may ask for prices at several quantities, or make conflicting statements about a part, and the intake form may capture only some of that. Missing quantity points must not be made up: with only one entry in `quantities` and a register showing breaks were requested, the quote covers that entry and admits the breaks were not captured. A conflict recorded in `ambiguous_register` on a field the price depends on is handled by quoting one value, identifying it, and writing out the alternative. Both rules for Claude come from quote-build in Anthropic's Claude for Manufacturing plugin.